Mid-run control in Claude Managed Agents (beta) takes two forms. Steering means sending additional user events, the messages your application passes to the agent, to guide it while it is still running. Interrupting means cutting in on the agent so that it changes direction. Neither requires the application to wait until the run has finished.